A high school debate coach runs practice rounds over video calls and wishes that everyone on the call could mark up one scoreboard together, seeing each other's changes as they happen. She asks a developer friend whether such a thing has a name and where to read about building it.

Her friend points her to the Collaborative Apps use-case guide in the Zoom plugin, a Claude plugin kept in the partner-built folder of Anthropic's knowledge-work-plugins GitHub repository. The guide describes collaborative Zoom Apps as apps that let multiple meeting participants interact with the same shared state simultaneously, "like Google Docs for Zoom meetings". Its examples are shared whiteboards, polls, text editors and dashboards. A scoreboard that every debater can update at once fits that description, because the whole call works on one shared state.